**Four conditions that lift Claude Code's security mod in a Cowork cloud session**

Four things must be true together before a Cowork cloud session that requests managed settings from its organization stops seating the security mod by default. Anthropic's settings route must have replied that nothing is set, and the server must have named a Free, Pro or Max plan for the launch's login. The login's organization has to match the one the host launched the session for, and the host's plan variable must agree or be absent. Nothing is then known to call for the seat, just as in the terminal, though a policy served afterwards restores Claude Code's `sec-default`.